A business owner who hasn't connected any ledger, payment processor or mailbox can still get payment reminders drafted. The input needed is a CSV file of accounts receivable (AR), meaning the money that customers owe, and the output is a set of reminder drafts. This no-connector path is part of invoice-chase, a skill in Anthropic's Small Business plugin.